`--transport` selects among remotes when a Server Card, the JSON document that describes a remote MCP server, lists more than one. In the MCP Inspector CLI, `--transport http` or `--transport sse` picks the first remote of that type, and the run exits `1` if the card has none. Without the flag, `--server-card` uses the first remote in the card.

```bash
mcp-inspector --cli --server-card https://example.com/mcp/server-card \
  --transport sse --method tools/list
```